`ZoomVideoSDKInitParams` holds the settings passed to `sdk->initialize` in the Zoom Video SDK for Linux. The quick start in the Zoom plugin's `video-sdk/linux` skill sets its domain to `https://zoom.us`, turns logging on, and gives a log file prefix. It also sets the raw data memory mode for video, share and audio to the same value, `ZoomVideoSDKRawDataMemoryModeHeap`.

```cpp
ZoomVideoSDKInitParams init_params;
init_params.domain = "https://zoom.us";
init_params.enableLog = true;
init_params.logFilePrefix = "bot";
init_params.videoRawDataMemoryMode = ZoomVideoSDKRawDataMemoryModeHeap;
init_params.shareRawDataMemoryMode = ZoomVideoSDKRawDataMemoryModeHeap;
init_params.audioRawDataMemoryMode = ZoomVideoSDKRawDataMemoryModeHeap;

sdk->initialize(init_params);
```